**Reasoning replayed in the wrong conversation**

An application can leave its prompt, tools and history code untouched and still send a thinking block alongside messages that never preceded it. On Claude Fable 5.1, Opus 5.5+ and other preserved thinking models, the Claude API recomputes the conversation record from the request and compares it with the block's `signature`, which is bound to the original conversation. The foreign block fails that comparison, so the reasoning is dropped under `drop_block` or the request fails under `error`. Causes to look for are multiplexed users and session keys shared between conversations.